**I check each Claude thread in Slack the moment it updates, because that seems most efficient. Any reason to do it differently?**

Yes: batch them. With Claude Tag, going through several threads in one sitting costs you less than handling the same number spread across the day. Each time you return, you pay for a context reload, getting the work back into your head before you can judge it, and scattered check-ins multiply those returns. The cost matters because Claude runs as many threads as you start, while every thread needing your judgment goes through you serially. Batching pairs with two other conventions for a manageable queue: one channel per project, and a ✅ reaction on threads you consider done.